**Passing every variable through to the container**

A subtitle-timing service wrote its own launcher for self-hosted Claude Managed Agents. For convenience, the launcher copies all of its environment variables into each sandbox where the agent's shell and file tools run, and the environment key is among them.

This gives agent code wide reach. An environment key can read events and post tool results in every session in its environment, and code that an agent runs can call the server with any credential its sandbox holds. A script in one subtitling job could read another job's events or post a tool result into it.

Two rules apply: keep the environment key out of the sandbox, and run each session in a sandbox of its own. The stacks for getting started and for deploying on Kubernetes already do both, so the team can adopt one or fix its launcher to match.